`anthropic.BetaManagedAgentsModelConfigParams` is the Anthropic Go SDK struct that selects the model for a Claude Managed Agents agent. It is the value of the `Model` field in `anthropic.BetaAgentNewParams`, and the model identifier, such as `claude-opus-5-6`, goes in its `ID` field. The `Model` field is set with this struct rather than with a bare string.

```go
agent, err := client.Beta.Agents.New(ctx, anthropic.BetaAgentNewParams{
    Name: "Coding Assistant",
    Model: anthropic.BetaManagedAgentsModelConfigParams{
        ID: "claude-opus-5-6",
    },
})
```